**OpenRush: an SEO plugin for Claude**

OpenRush is a plugin in the Claude marketplace built around SEO (search engine optimization) and competitor analysis with live search data. Its marketplace summary names four areas of work: keyword research, rank tracking, gap analysis and site audits.

The listing says that once OpenRush is connected to Claude, a user can research keywords, analyze competitors and check live Google search results. The same connection lets the user track their own search traffic and ad spend.

Part of this work draws on search results in general. A SERP is a search engine results page, the list of results returned for a query. According to the listing, Claude can pull real ranking data from live Google SERPs and from a full search index. It can also find a user's competitors, find keyword gaps, and audit a site for issues.

The remaining work draws on the user's own Google accounts. The listing states that Claude can read three of them: Google Search Console, Google Analytics and Google Ads. From these it can get real clicks, sources, positions, spend and conversions. A site owner using OpenRush can therefore ask Claude both about how pages rank on Google and about what the owner's own accounts have recorded.